Claude in Chrome offers two levels of control. If the user chooses, Claude works through a task without asking for approval of each step. Before it acts on a page, a separate safety check reviews the action for risk and for instructions hidden by the site, and anything that seems off is surfaced to the user. Those who prefer more control can switch to Permissions Mode, where access is granted one site at a time.